A `custom_id` labels one request within a batch sent to the Message Batches API, and no two requests in the same batch may share a value. Its job is to link each result back to the request that produced it, because result order is not guaranteed. A descriptive value makes that link easy to read, as in this Python request:

```python
from anthropic.types.message_create_params import MessageCreateParamsNonStreaming
from anthropic.types.messages.batch_create_params import Request

request = Request(
    custom_id="product-description-lamp",
    params=MessageCreateParamsNonStreaming(
        model="claude-opus-5-6",
        max_tokens=1024,
        messages=[{"role": "user", "content": "Describe a desk lamp."}],
    ),
)
```